# Briefing: where Token Weather's numbers come from

**Subject.** Token Weather, a Claude Code mod in anthropics/claude-code-playground, displays context-window use above the prompt. Its figures are real readings, not estimates.

**The call.** The mod calls `$.session.usage()` and reads the `context` it returns:

- `tokens` is the number of input tokens the last response was answered over, with uncached, cache-written and cache-read tokens counted together.
- `window` is the context window of the model the session is using.
- `percent` is `tokens` over `window`.

**Agreement with the status line.** Claude Code's status line shows the same three figures under the names `total_input_tokens`, `context_window_size` and `used_percentage`.

**Cost.** The reading is free. Because the mod doesn't ask for a breakdown, it sends no token-count request, and the mod doesn't call a model itself.

**Timing.** Readings are taken in two hooks. The `session.start` hook takes the first one, which lets the band show before any turn has happened. The `turn.complete` hook takes another after each main-loop turn, and turns run by subagents are skipped. A third hook, `ui.render` with `{component: "AbovePrompt"}`, draws the one-line band.

**Background.** This data source was not part of the original plan. The idea that Claude wrote for the mod left open which event or call would give the token counts, and `$.session.usage()` was found during the build. Since it returns what the status line shows, the finished mod could report actual usage in place of an estimate.